**`ant apply`**

`ant apply` is the subcommand of Anthropic's `ant` CLI that syncs Managed Agents resources from files in a repository. It is the recommended flow for defining agents, environments, skills, memory stores, vaults and deployments, each kept as one file (or, for a skill, one directory). A run prints a plan, creates or updates whatever differs, and writes each resource's ID to `claude-lock.json`, a file that should be committed. It needs `ant` 2.18.0 or later.